Near 400K is the figure that most current 1M models moved to for their automatic compaction size in Claude Code 2.1.334, in `-p` and SDK runs as well as other sessions. Third-party providers and setups with telemetry off had it immediately, while elsewhere it was described as rolling out. Anyone who wanted to check or adjust the size could use a new row in `/config` named Auto-compact window, which shows and changes the same size as `/autocompact`. The setting that moved is auto-compact's per-model auto setting.